The PubMed connector is a listing in the Claude marketplace, found at claude.com/marketplace/plugins/pubmed-connector. Its one-line description reads "Search biomedical literature from PubMed." Once added to Claude, it provides access to two bodies of material: the biomedical citations held in PubMed, and the full-text archive of PubMed Central, abbreviated PMC. The listing page carries an "Add to Claude" link.